# Questions and answers: Claude Opus 4.5 on cloud platforms

Anthropic announced the deprecation of Claude Opus 4.5 on November 23, 2026. A deprecated model still works but is no longer recommended, while a retired model fails every request.

**Which model IDs did the announcement cover?**
It covered `claude-opus-4-5-20251101` and the same model's ID without a date, `claude-opus-4-5`. Their retirement on the Claude API was set for January 22, 2027.

**Did Claude Platform on AWS get a different date?**
No. January 22, 2027 was also the date given for Claude Platform on AWS and for Claude Models on Google Cloud (Anthropic managed).

**What about Amazon Bedrock?**
Amazon Bedrock and Claude Models on Google Cloud (Google managed) are partner-operated. Each sets its own schedule, so Anthropic's date doesn't settle the question there.

**Our Azure subscription reaches Claude Opus 4.5 through Microsoft Foundry. When does access end?**
That depends on the subscription's traffic. The announcement gave February 22, 2027 to Azure subscriptions that sent requests to Claude Opus 4.5 before January 22, 2027. Every other subscription kept January 22, 2027.

**Which model should replace it?**
Anthropic named two: `claude-opus-5-6` and `claude-opus-5-5`. Claude Opus 5.6 was the first recommendation. Claude Opus 5.5 was the alternative for an organization that can't meet the data retention requirement of Claude Opus 5.6.

**If we pick Claude Opus 5.5, is the Claude Opus 5.6 migration guide still useful?**
Yes. That guide lists what to change, and most of the changes apply to Claude Opus 5.5 as well. "What's new in Claude Opus 5.6" explains how the two models differ.